**One accumulator instance per connection**

An accumulator instance is the state that collects `event_delta` text fragments into a running preview until the buffered `agent.message`, the authoritative record, arrives to replace it. In Claude Managed Agents (beta), run a separate instance for every stream connection. The logic inside does not change with the stream type: the accumulate-and-reconcile pattern written for the session-level stream applies as written to a session thread stream in a multiagent session.